The `match` block of an Anthropic federation rule lists what a Microsoft Entra token must contain before Workload Identity Federation exchanges it for a Claude API access token. The recommended form pins three values:

```json
"match": {
  "audience": "<APP_ID>",
  "claims": {
    "oid": "9f8e7d6c-1a2b-3c4d-5e6f-...",
    "tid": "<TENANT_ID>"
  }
}
```

Enter the managed identity's object ID in full for `oid` (it is shortened above) and your tenant ID for `tid`. Copy `audience` from the `aud` claim of a decoded token; `<APP_ID>`, the audience app registration's client ID, is the v2.0 form. That field turns away tokens issued for other applications.